**Q: The keyless Foundry option for the Claude Office add-in uses `user_impersonation`, so I assume I have to host a server that does an on-behalf-of token exchange?**

A: No. In the keyless direct Foundry path described by the claude-for-msft-365-install plugin, you run no backend, and Azure validates the token itself. The token's audience (`aud`) is `https://cognitiveservices.azure.com` and its scope (`scp`) is `user_impersonation`. Azure checks the signature and audience, then authorizes the call by the user's **Cognitive Services User** role on the resource. The `user_impersonation` permission is a delegated permission for the add-in's per-user interactive sign-in. It is not a server-side on-behalf-of exchange, which Azure AI resources do not support.